**Q: I'm a Claude Tag admin but not an Owner of our Claude organization. A colleague told me I can't touch where bundles apply in Slack at all. Is that true?**

Your colleague is mostly mistaken. Choosing where a Claude Tag bundle applies is open to two roles: an Owner in the Claude organization and a Claude Tag admin. As an admin, you can apply a bundle to **Slack** (every connected workspace and channel), to a workspace, or to an individual channel.

There is one exception. Attaching a bundle to channels by name, meaning a group of channels matched by their names, requires an Owner. If you want that kind of attachment, ask an Owner in your Claude organization to set it up.